Analytics chat in Claude Enterprise answers questions about the organization's usage asked in plain language. Type something like "who are our top spenders" and Claude returns a chart with a short written summary. Follow-up questions refine, drill in or pivot without starting over. Results cover the last 30 days by default, and a different range applies only if the question specifies one. The underlying data refreshes daily.